Approval state, in the handoff contracts of the Claude for Manufacturing plugin (anthropics/claude-plugins-official), is part of the payload and is not left as an assumption. The rule applies where a chain of skills gates before a handoff. In that case the contract passed to the next skill carries who approved it and when. The consuming skill can then tell an approved determination from a draft one without inferring it from context.